A team that runs the Claude Code CLI on Microsoft Foundry, Amazon Bedrock, or Google Cloud's Agent Platform, the three third-party providers the CLI supports, should know that the Claude Desktop app uses Anthropic's API by default. Gateway routing is possible for Desktop. Running the Code tab on one of those three providers, or on a self-hosted LLM gateway, is done through Claude Desktop on 3P.